**Checklist, please: what has to change in my request to enable tool search on the Claude API?**

There are three requirements, plus one rule.

1. Add a tool search tool to `tools`, either `tool_search_tool_regex_20251119` or `tool_search_tool_bm25_20251119`.
2. Keep every tool definition in the `tools` array. Deferred tools are still sent in full.
3. Set `defer_loading: true` on each tool that shouldn't load up front.

The rule is that at least one tool must remain non-deferred. Normally that is the tool search tool itself, which should never carry `defer_loading: true`. Its entry looks like this:

```json
{"type": "tool_search_tool_bm25_20251119", "name": "tool_search_tool_bm25"}
```

Use a Claude 4.5 or later model.